**Q: Local scheduled task in Claude Desktop, model left on Default, org default override on. Which model does it start on?**

It starts on the value of your managed `model` key. This holds when the organization default model overrides user selection and the local scheduled task runs on its schedule or from **Run now**.

Two conditions change the result. If the managed model isn't available to the user, or the app is older than Claude Desktop v5.9827.0, the task starts on the organization default, as long as the user can select it. Ordinary new local sessions in the Code tab differ: with the override on, they start on the organization default when the user can select it.